`user.interrupt` is the Claude Managed Agents event that stops a running agent. It jumps the queue, moving ahead of any pending user messages, and forces the session into `idle`. Send it when a user issues a command such as "stop", "nevermind" or "cancel". The exception is a session paused at its budget, which accepts the event and ignores it.